Who ended the link, and when? For a user profile whose status is `disconnected`, the `GET /v1/user_profiles/{id}` response in the Claude Platform OAuth beta answers both questions. If someone with the Billing or Admin role at the customer's organization removed your app, the reason reads `revoked_by_admin`. If the unlinking came from your own organization or back end, it reads `revoked_by_app_owner`. That pair isn't the complete set of reasons. The time is in `last_revoked_at`, and the cause is in `last_revoked_reason.type`.